**Q: If I ask the Claude for Financial Advisors portfolio review about one IRA, I assume it rolls up to the whole household anyway, since that's how drift is measured?**

No. The portfolio-rebalance-review skill in Anthropic's plugin tells Claude to take the advisor's grain literally, meaning the level that the advisor named. A household and a single account are both valid subjects, because firms vary in whether compliance and risk tolerance are judged at household or account level. In the skill's example, "The Harrington IRA" means that account, and "the Harringtons" means the household. Claude is not to silently widen a named account to its household or narrow a household to one account. Whichever you named is what the drift denominator, the flags and the memo are about.